**Q: I came across fal in the Claude Marketplace. What kind of company is it, and what's the Claude connection?**

fal describes itself as a generative media platform, which means a platform for producing media with AI models. Its stated purpose is creating and scaling AI applications in four formats: image, video, audio, and 3D. The Claude Marketplace listing for fal carries two labels, "Generative media platform" and "Powered by Claude." The Claude connection shows up in fal Agent, a creative agent that is built on the fal platform and powered by Claude. The listing does not name a particular Claude model version for it.